**Dropping my individual Claude account after a separate Team upgrade**

When we moved to Claude Team, I declined the in-place upgrade and kept my Pro account. Now I only want Team. Does the old account go away by itself?

It doesn't. Choosing to keep your personal account leaves the individual subscription active and puts the Team plan in a separate Claude organization. To use only the Team plan from here, you need to do two things: cancel your paid individual subscription and delete your individual Claude account. Check what's in the personal account first, since your earlier chats and projects stayed there and data isn't shared between the separate accounts.